One way to prepare the Zoom Meeting SDK for Web for Zoom for Government (ZFG) is through the project's npm dependencies, as an alternative to configuring ZFG endpoints in code. The entry for `@zoom/meetingsdk` is given a ZFG version. In the Meeting SDK web reference of the Zoom plugin, part of Anthropic's knowledge-work-plugins repository, the version used is `3.11.2-zfg`.

```json
{
  "dependencies": {
    "@zoom/meetingsdk": "3.11.2-zfg"
  }
}
```